# Review notes: a Google Cloud inference change for self-hosted Claude Managed Agents on Docker Compose

A teammate wants the team's self-hosted Claude Managed Agents server, run with Docker Compose, to call Claude Models on Google Cloud (Google managed). The proposal adds the block below to the settings file, edits `docker-compose.yml` to pass `GOOGLE_APPLICATION_CREDENTIALS` and its file to the server, renews the Claude API key, and ends with a restart.

```yaml
inference:
  provider: vertex
  project_id: my-project
```

**Blocking: `region` is missing.** The `vertex` provider requires it. Choose a location of Google Cloud's Agent Platform that offers the team's models, such as `us-east5`, or use `global`. Confirm `project_id` too, because that project both runs the calls and pays for them.

**Blocking: a restart won't apply the credential.** Restarting doesn't reread `.env` or `docker-compose.yml`. Since this change edits one of them, run `docker compose up -d`, and check the provider afterward.

**Blocking: Google Cloud setup isn't listed.** The server authenticates with Google Application Default Credentials, which here means the file that `GOOGLE_APPLICATION_CREDENTIALS` points to. A service account attached by Compute Engine, Cloud Run, or GKE would also qualify. Give the identity `roles/aiplatform.user` on the project, and enable `aiplatform.googleapis.com` and the needed Claude models there.

**Drop: the API key renewal.** Under `vertex` the server disregards `ANTHROPIC_API_KEY`, `ANTHROPIC_AUTH_TOKEN`, and `ANTHROPIC_BASE_URL`, as it does for every provider but `anthropic`. The lone exception, a model gateway whose key is read from one of those variables, doesn't apply here.

**Optional.** If the account knows a model by another ID, add `model_id_overrides` under `inference:`, for instance `claude-haiku-4-5: claude-haiku-4-5@20251001`.